**Keeping a symlink from redirecting a worktree**

A symlink checked into a repository could send a new worktree to a location outside that repository. Claude Code rejects any hook-supplied worktree path that goes through a symlink below the repository root. It also turns down absolute paths that still have `..` or `.` segments in them. In both situations the error identifies the component that was rejected. Authors of a WorktreeCreate hook avoid the refusal by normalizing the path and making sure that no symlink inside the repository lies along it.